A company can be approved for the beta Enterprise Frontier Safeguards program and still be unable to accept the terms in the organization it is viewing. The way forward then is the **Contact support** button, and the Verification Portal signals the situation with the text **Setup isn't open for this organization yet**. By contrast, an applicant from a vendor's link who is clear to move straight into setup sees the application page read **Approved**, together with **Finish setup**.